An edit to a GitHub Enterprise (GHE) configuration does not put a full copy of the configuration into the Compliance API activity feed. Settings the admin left alone get no before-and-after pair, and only the changed ones do. A rotated secret credential shows up solely as the fact that it was replaced, because its value is never recorded. These rules govern the `ghe_configuration_updated` activity, returned by `GET /v1/compliance/activities` as a `GheConfigurationUpdated` object.